**Q: I saw `amount="75000"` in a Claude Enterprise spend limit call. Is that really a $75,000 cap for one person?**

No, for a USD limit it is $750. The Spend Limits API expresses money as a decimal string in minor units, which for US dollars means cents. This Python call sets a $750 per-user limit:

```python
client = anthropic.Anthropic()

spend_limit = client.beta.organization.spend_limits.set(
    scope={"type": "user", "user_id": "user_01AbCdEfGh"}, amount="75000"
)
```

The Usage and Cost Analytics API follows the same convention for all of its monetary values, such as `cost.amount` on a cost row. Send amounts as strings, and convert from dollars first: passing `"750"` for a USD limit gives the member $7.50.